A real estate listing tool queues prompts for Claude, and agents sometimes submit the same request twice. To catch repeats, the Ruby developer wrote a method that compares role and text one attribute at a time.

Plain `==` does this work in the Anthropic Ruby SDK. Parameter and response objects inherit from `Anthropic::Internal::Type::BaseModel`, where equality is structural, meaning that objects are compared by the values they hold. Two separately built objects with identical values are equal.

```ruby
first  = Anthropic::MessageParam.new(role: "user", content: "Describe a two-bedroom loft")
second = Anthropic::MessageParam.new(role: "user", content: "Describe a two-bedroom loft")

puts("duplicate request") if first == second
```

The rule applies to what comes back from the Claude API as well. If two API calls return the same values, comparing their responses with `==` returns true, so the developer can drop the attribute-by-attribute method in both places.